The ap-processor skill, from Anthropic's small-business plugin, names sales tax and freight among the bill categories that routinely go wrong. Its coding rules say that sales tax on a resale purchase should be flagged, because the owner may be paying tax they are exempt from. They also say that freight on materials for a job is coded as job cost, together with those materials, because freight parked in overhead hides real job cost.